`system`, `tools`, and earlier messages are the parts of a stored Claude Fable 5.2 conversation to leave untouched when you resume it. After a change to any of them, the request can fail the prefix check, and a request that fails this check gets a 400 error. New instructions can still be given partway through. Put them in the newest turn, or append a system message to the conversation where mid-conversation system messages are available.